# Questions and answers: tracing streams with the Anthropic Java SDK

**My tracer provider is registered, yet the Java SDK sends it no spans. Why?**
Look at the version of `opentelemetry-api` in your build. Another dependency can set it below 1.57.0, which keeps the SDK's spans from reaching the registered provider (the OpenTelemetry object that creates spans) or keeps trace context from reaching the Claude API. Upgrading to 1.57.0 or later fixes it.

**Why does the `anthropic.messages.create` span for my stream never finish?**
Two events end it: consuming the entire stream, or closing the stream. If your handler stops partway, for example when a user cancels, close the stream there.

**I enabled content mode. Where is the model response?**
Content mode, set with `traces.contentMode` or `ANTHROPIC_OPEN_TELEMETRY_TRACES_CONTENT_MODE=content`, adds prompts and responses to spans. For a stream, the response is recorded only if you read it with `messages().createStreaming()`.

**Our other services use different languages. What do they call?**
The equivalents are `messages.stream()` in Python and TypeScript, `Messages.CreateStreaming()` in C#, `Messages.NewStreaming()` in Go, `messages->createStream()` in PHP, and `create_stream(params).accumulate()` in Rust.

**I start a span for each batch of events that I process. Why aren't those spans under the SDK span?**
Spans begun while a stream is being read are placed at the same level as the SDK span, as siblings. Open a span of your own before making the call and end it after the read loop finishes. The request span and your processing spans are then grouped under that span.